Messages and token counting, in a single workspace, mark the limits of what one Claude API authentication method can reach. That method is meant for apps on iOS and macOS. It gives the app a short-lived access token, which removes the work of creating, copying and rotating a key, and the app can call Claude directly from the device. Its name is App Attest.